Hand-rolling an HTML index of results is the wrong move when finishing an eval of a Claude app with the Claude API skill. The deliverable is a generated report, and two scripts can produce it. Both take the flow directory (`.claude/hillclimb/<flow>/`) as input and write the same `trajectory/scores.tsv`, and which one runs depends on what is on disk. Located in `shared/evals/report/`, they are `build-report.mjs` and `build-report-lite.mjs`.